**Numeric result codes from the Zoom React Native wrapper's Android side**

A numeric result code is what an app receives on Android after it asks the Zoom Meeting SDK React Native wrapper to join or start a meeting. The Zoom plugin for Claude, which is partner-built and lives in the anthropics/knowledge-work-plugins repository on GitHub, says so in its native bridge notes. Those notes name the two calls that resolve such codes on the Android bridge (the wrapper's native layer for Android): `joinMeeting` and `startMeeting`.